Ingrid is rebuilding a deployment script in TypeScript. Nobody noted down the access value that belongs to one of the team's Claude Platform tunnels, so she needs to see it. Her runbook also has a later step for swapping it out.

Both jobs have a method on the beta Tunnels resource of the Anthropic TypeScript SDK, and both concern the tunnel's token. `client.beta.tunnels.revealToken(tunnelID, { ...params })` reveals it through /v1/tunnels/{tunnel_id}/reveal_token. `client.beta.tunnels.rotateToken(tunnelID, { ...params })` rotates it through /v1/tunnels/{tunnel_id}/rotate_token. Revealing may sound like a read, but it is sent as a POST, just as rotating is. Each method takes the tunnel's ID first and returns a `BetaTunnelToken` rather than a `BetaTunnel`.

```ts
// client: the SDK client; params: each call's request parameters
const revealed = await client.beta.tunnels.revealToken(tunnelID, { ...params });
const rotated = await client.beta.tunnels.rotateToken(tunnelID, { ...params });
```